**New to this. Does Warp come with anything for checking whether the automation is actually working, or would I have to build that myself?**

Warp's Claude Marketplace listing says those pieces come with the platform. It names three built-in features: evals, benchmarks and self-improvement. Evals and benchmarks are ways of testing and measuring how agents perform. In the listing's words, these features "help teams automate development, measure performance, and continuously improve." Warp itself is described there as an open platform for building and running cloud software factories, which orchestrate specialized agents to automate engineering workflows, so the measurement features apply to the development work those agents carry out.